Grace manages collaboration tools and was asked how many tokens Claude Meetings uses. The line in her report looks too small. She queries the legacy Claude Enterprise endpoint `GET /v1/organizations/analytics/usage_report` with a `read:analytics` API key and `group_by[]=product`.

The `claude_meetings` value covers work that Claude Meetings runs for the organization rather than for a user account. Some of that work is reported under `claude_code` instead, including work from before the organization's reports began to show `claude_meetings`. Other Claude Meetings usage, such as Claude using a member's connectors in a meeting, is reported as that member's own usage and does not appear under `claude_meetings`. Grace should present the row as a partial figure and note that some meeting work sits under `claude_code`. New integrations should use `GET /v1/organizations/analytics/usage` instead.